An agent that writes and debugs scripts for a CAD plugin handles both one-line renames and multi-file rewrites with repeated test runs. Its developer wrote a keyword classifier to guess which requests deserve careful reasoning, and the classifier guesses badly.

Adaptive thinking hands that decision to the model: Claude determines when and how much to think. It is supported on Claude 4.6 and later models and on Claude Mythos Preview, and the request enables it like this:

```text
thinking: {type: "adaptive"}
```

Anthropic recommends it for agentic work such as multistep tool use, complex coding and long-horizon agent loops, which describes this plugin agent well. Thinking is especially helpful for complex multistep reasoning and for reflection after tool use, for example working out why a test run just failed before editing the script again.